**Q: I'm new to Zoom development. How do I register an app for my backend service, and which values should I copy down afterwards?**

Backend services use a Server-to-Server OAuth app, the type meant for services that need no user interaction. The Zoom plugin's Authentication Guide (in Anthropic's `knowledge-work-plugins` repository, under `partner-built/zoom-plugin`) lists four setup steps:

1. Open the Zoom App Marketplace at marketplace.zoom.us.
2. Click **Develop** → **Build App**.
3. Select **Server-to-Server OAuth**.
4. Note the credentials.

There are three credentials to record: the Account ID, the Client ID and the Client Secret. All three are used when the service requests an access token from Zoom.